Analyzing results is the stage of prompt engineering where you read a prompt evaluation report, which shows how each test case performed. Claude Academy's course Claude with Google Cloud's Vertex AI recommends using the report's detailed feedback to identify the specific areas where the prompt needs improvement. It also advises looking for patterns across multiple test cases, so that you understand systematic issues rather than one-off problems.